The identity that a self-hosted Claude Managed Agents server uses for its secret manager can read every secret under the prefix set in `secret_store`. That prefix is the name range where the server writes the secrets of vault credentials, and the server has a single identity for all of it. When two groups must not be able to reach each other's credentials, one shared deployment therefore can't keep them apart. Run a separate deployment for each group. Every such deployment needs an identity of its own, together with its own prefix or its own key vault.